# Briefing: How the Zoom Plugin's RTMS Bot Starts and Stops

**Subject.** The Zoom plugin (`partner-built/zoom-plugin` in Anthropic's knowledge-work-plugins GitHub repository) includes a JavaScript example of an RTMS bot. RTMS stands for Real-Time Media Streams, which carry meeting media over WebSockets.

**Intended use.** The plugin recommends this kind of bot for passive transcription and analytics. It suits projects that only observe or transcribe, that want minimal resource usage, that prefer to run invisibly, or that process external meetings with permission.

**Gaining access.** In the plugin's comparison, an RTMS bot authenticates by a REST API trigger plus a webhook and does not depend on any participant, so join retry logic does not apply. The alternative, a Meeting SDK bot, presents a JWT plus an OBF token and requires the owner to be present, which makes retry logic necessary.

**Startup sequence.** The complete example reflects that webhook-based model in its first three steps, of which the REST trigger is optional:

```javascript
await triggerRTMSStart(MEETING_ID);
const rtmsInfo = await waitForRTMSWebhook(MEETING_UUID);
const rtms = new ResilientRTMSConnection(rtmsInfo, config);
await rtms.connect();
```

The webhook awaited here is `meeting.rtms_started`. After connecting, the fourth step passes every message on `rtms.mediaWs` to `parseMediaFrame` and the resulting frame to `processMediaFrame`. The fifth step registers the shutdown handler.

**Two exits.** An interrupt produces a clean stop with status 0:

```javascript
process.on('SIGINT', () => {
    console.log('[RTMS] Shutting down...');
    rtms.cleanup();
    process.exit(0);
});
```

An error thrown during setup produces status 1 after an ABORT line is logged:

```javascript
console.error('[RTMS] ABORT:', error.message);
process.exit(1);
```